# How token accounting changes from Claude Haiku 4.5 to Claude Haiku 5.5

A tokenizer splits text into the tokens that the Claude API counts. Claude Haiku 5.5 shares its tokenizer with Claude 4.7 and later models, and that tokenizer turns identical input text into approximately 30 percent more tokens than Claude Haiku 4.5 produces. The precise increase varies with the content. Messages API requests, responses, and streaming events keep the shape they had, so the tokenizer's effect falls on whatever is measured or budgeted in tokens.

Four consequences follow for text. The `usage` fields and token counting results report larger numbers. A fixed number of tokens holds less text. A `max_tokens` value tuned on Claude Haiku 4.5 might truncate equivalent output. Cost estimates need to be rebuilt from Claude Haiku 5.5's own counts and prices, which include higher prices for long prompts.

Images are measured in visual tokens, and the two models sit in different resolution tiers:

| Model | Tier | Downscales images above |
| --- | --- | --- |
| Claude Haiku 5.5 | High-resolution | 2,576 pixels on the long edge or 4,784 visual tokens |
| Claude Haiku 4.5 and earlier Haiku models | Standard | 1,568 pixels on the long edge or 1,568 visual tokens |

A 2,000 by 1,500 pixel image takes about 2.5 times as many visual tokens on Claude Haiku 5.5 as on Claude Haiku 4.5.

Multi-turn conversations grow for another reason. Thinking blocks are the content blocks that carry the model's reasoning. Claude Haiku 4.5 retains only those of the latest turn, while Claude Haiku 5.5 keeps earlier turns' blocks in context, where they add input tokens. Thinking block clearing removes the older ones.

Reliable figures come from counting prompts again with `model` set to `claude-haiku-5-5`; measurements taken on Claude Haiku 4.5 should not be reused.